**The identity behind a Linked billing back end**

Calls from a Linked billing back end to the Claude API are made as a non-human account in your Claude organization, known as a service account. Linked billing is a Claude Platform beta. Among all such accounts, just one is able to bill the customers linked to a given app, and two apps can't share it, so each app needs a separate one. You name that account on the app's **Client authentication** tab, under **Operator service account**.